A `null` value for `budget` takes the spend cap off a Claude Managed Agents session entirely (beta `managed-agents-2026-04-01`). The budget is the hard, list-priced limit added when the session was created. Its removal works in one direction only: that session can never have a budget added again.

```bash
curl -X POST https://api.anthropic.com/v1/sessions/$SESSION_ID \
  -H "Content-Type: application/json" \
  -H "x-api-key: $ANTHROPIC_API_KEY" \
  -H "anthropic-version: 2026-10-21" \
  -H "anthropic-beta: managed-agents-2026-04-01" \
  -d '{ "budget": null }'
```

The cURL request goes to the session's own URL, with `$SESSION_ID` holding an ID such as `sesn_abc123`.